**What happens to running commands when a runner shuts down**

A command that Claude is still executing gets terminated along with its session's process tree when a Claude Code self-hosted runner shuts down gracefully. A process that outlived its shell command, such as a service that daemonized, isn't ended by that step. Before the termination, the runner gives running turns up to `--drain-wait-sec` seconds, which is `0` unless you change it. Afterward it runs the `post-session` lifecycle hook. This sequence of wait, terminate and hook is called the drain. It applies to runners in self-hosted environments (Team and Enterprise plans, public beta).